**Forum thread: "New workspace lists no rate limits, then my fix crashes"**

**Tomás:** I created a workspace and want to cap its Claude Opus 4.x traffic with the Claude Rate Limits API. Using our Admin API key, `client.organization.workspaces.rate_limits.list(workspace_id)` in the Python SDK gives me nothing, so I have no `rate_limit_id` to update.

**Adaeze:** That's expected. By default the workspace list shows only groups with an override, a value stored on the workspace, and yours has none. The `include_inherited` query parameter defaults to `false`. Set it to true and one request brings back overrides plus values inherited from the organization, including the groups you can set limits for and their IDs. Keep it a real boolean; anything else gets a 400.

**Tomás:** That works, but `', '.join(entry.models)` blows up on the last entry.

**Adaeze:** That's the `batch` group, whose `models` is null. Check before joining:

```python
import anthropic

client = anthropic.Anthropic()

rate_limits = client.organization.workspaces.rate_limits.list(
    "wrkspc_01JwQvzr7rXLA5AGx3HKfFUJ",
    include_inherited=True,
)

for entry in rate_limits:
    models = f" ({', '.join(entry.models)})" if entry.models else ""
    print(f"{entry.rate_limit_id} {entry.group.type}{models}")
    for limit in entry.limits:
        print(f"  {limit.type}: {limit.value} ({limit.source.type})")
```

The iteration pulls extra pages for you, and `limit.source.type` prints `workspace` for an override or `organization` for an inherited value.

**Tomás:** One model group from our organization list is still absent.

**Adaeze:** A group has to meet two conditions: it applies to the workspace, and it has an organization-level value. For a model group, applying means the workspace can access at least one of its models. Overrides play no part in whether it appears.